After reading several machine-written proofs that had each been marked correct by their own checking step, a graduate teaching assistant finds gaps in them and wonders how the check missed those gaps. The README of Anthropic's math-olympiad plugin for Claude Code names this as the problem that the plugin addresses: "Self-verification gets fooled." Self-verification is a solver checking its own work. The README's explanation is that a verifier that sees the solver's reasoning is biased toward agreeing with it. The plugin responds by withholding that reasoning: its verifier is given only the clean proof, never the reasoning trace, and it runs adversarial checks on that proof.